Nine out of ten questions to a houseplant-care chatbot are about watering schedules, and the tenth describes a puzzling mix of symptoms. The developer wants quicker, cheaper replies from Claude's Messages API, and his first idea is to stop Claude from reasoning altogether.

The better first step is to lower effort, the setting that makes responses faster or cheaper when reduced. At lower effort, Claude can still think about the rare hard request, so the sick-plant question keeps its chance at careful reasoning. Turning thinking off through `thinking.type` removes up-front reasoning from every request that carries the setting.

Availability is the second reason. Many models don't allow thinking to be turned off at all; Claude Sonnet 5.6, for example, always thinks. Code that turns off thinking fails on such a model, while low effort works on both kinds.